**I sent a fallback credit token, got `variant_fields_present`, and the retry was still served. I assume the credit gets applied to my bill later?**

It doesn't. On the beta Messages API (`POST /v1/messages`), a best-effort retry that was served while the credit was `not_applied` with reason `variant_fields_present` has already been charged at normal price, and nothing is redeemed retroactively.

The token may still be usable, though. Remove the fields listed in `usage.fallback_credit.status.remove_to_redeem` and send the corrected request again with the `fallback_credit_token`. If that re-send arrives within the token's five-minute window, it can still redeem, meaning it is billed as if the conversation had been on the retry model all along. The earlier served retry keeps its normal price either way.